Hassan administers the network at a logistics company. An agent's long-lived connection to a remote MCP server drops after roughly a minute of quiet, yet it works fine from a home network. The company routes outbound traffic through a proxy.

The MCP Events extension (SEP-3415, created 2026-10-05) anticipates this. Intermediaries such as a server's load balancer or a client's egress proxy commonly close idle connections after 60 to 100 seconds. For `events/stream` push subscriptions, each side SHOULD keep the heartbeat interval, the spacing of keepalive messages, below the idle timeouts of the intermediaries it knows about.

Hassan's team knows its proxy's timeout, so the client suggests a shorter interval, for example `"heartbeatMs": 15000` in the `events/stream` params. The server accounts for its own load balancer. The team then checks `heartbeatMs` on `notifications/events/active`, since the server's grant is the value that applies.